**My understanding is that Anthropic's Financial Analysis Solution only hooks into outside data vendors, not a firm's own data. True?**

That's mistaken. Besides its links to external data providers, Anthropic's Financial Analysis Solution (FAS) has a set of enterprise analytics integrations: native connections to Databricks, Snowflake and Box. These are what give agents access to a firm's proprietary data lakes, its financial models and its internal research. An agent built on FAS, which Anthropic offers as a base for financial services AI agents, can therefore draw on in-house material held in Databricks, Snowflake or Box as well as on vendor data.